**How do I get past the first batch of results in the Spend Limits API?**

*I tried thinking of `page` as 2, 3, 4, but the response has some odd token instead.*

`page` takes a cursor, not a page number. In the Claude Enterprise Spend Limits API, two endpoints paginate with an opaque cursor: `GET /v1/organizations/spend_limits/effective` and `GET /v1/organizations/spend_limit_increase_requests`.

1. Your first request returns up to `limit` rows and a `next_page` cursor.
2. Send that cursor, unmodified, as the `page` parameter of the next request.
3. Repeat until `next_page` is `null`.

If you use an Anthropic SDK or the `ant` CLI, they fetch further pages as you go through the results, so `limit` sets the page size and not the total.